**Q: Where do the hours come from when payroll-prep reads Gusto? Some of our time data is entered through another system.**

The payroll-prep skill in Anthropic's Small Business plugin reads hours with Gusto's `list_time_records` tool, passing the period start and end, and tells Claude to check the `source` field first. A value of `native` means shifts with clock-in, clock-out and breaks. A value of `third_party` means the records are timesheets, and Claude calls `get_time_sheet` on a timesheet's top-level id to get the per-day lines. A value of `none` means Gusto holds no hours, so the skill switches to its spreadsheet path, where the owner uploads the timesheet.